# Which way to set Claude Code's auto-compact window: a decision guide

Claude Code compacts a conversation once the context fills up to the auto-compact window. Pick the method by how far the size should reach.

**You want one size across all your models.** Add `"autoCompactWindow": 200000` to a settings file such as `~/.claude/settings.json`. A model for which you have saved a window with the `/autocompact` command keeps that window, because the per-model value outranks this key within the same file.

**You want a different size just this once.** Launch with the flag:

```bash
claude --autocompact 500k
```

Nothing you have saved is modified, and the size overrides every settings scope, even managed settings.

**You run Claude Code from a script or configure a cloud environment.** Set the environment variable to a token count:

```bash
CLAUDE_CODE_AUTO_COMPACT_WINDOW=200000 claude
```

As long as Claude Code accepts the value as usable, it wins over `--autocompact`, `/autocompact` and `autoCompactWindow`. While it is in effect, running `/autocompact` only reports the override and saves nothing.

**You want the size to follow you into cloud sessions.** Sign in with a claude.ai subscription and run `/autocompact` with a size from a terminal, VS Code, the Desktop app or claude.ai/code. Claude Code stores it on your account for the current model. The session must be outside a project thread and must not have `CLAUDE_CODE_AUTO_COMPACT_WINDOW` set. Terminal and VS Code sessions also need Claude Code v2.1.340 or later with feature-flag fetching turned on.